Descript's internal evaluation framework for Underlord, its video editing agent, compared frontier models along three dimensions: "Don't break things," "Do what I asked," and "Do it well." The team ran more than 100 test cases taken from real user queries and weighted the set toward nuanced and difficult edits. Each test is scored by an LLM-as-judge, meaning a language model acting as the grader, which Descript has calibrated against human reviewers.